The page that Anthropic published for its webinar "Claude Rearview Roadmap Review: October 2026" gives a reason for attending. It says that Claude ships across chat, Cowork, Claude Code and the Claude Platform every month. It then argues that "release notes can’t tell you which changes matter for your org." In Anthropic's framing, an organization's rollout plan depends on knowing what has changed and what matters the most.